BlueFlame AI, a Claude Platform customer, serves alternative investment managers who need to perform sophisticated financial analysis at institutional scale while operating with lean teams. Henry Lindemann, BlueFlame's COO and co-founder, described these clients in Anthropic's case study as lean organizations and "businesses with institutional expectations." He added that some may have 50 people managing a very significant pool of capital.